**Q: I've got an Admin API key with `read:plugins`. I figured I could set `organization_id` to a sister organization and see its plugin versions, but I get a 404. Why?**

That key can't read another organization. On List Plugin Versions (`GET /v1/organizations/plugins/{plugin_id}/versions`) in the Claude Plugins API for Claude Enterprise, only a `read:org_audit` or `read:compliance_org_data` key created for all of a parent organization's linked organizations can target a child organization. Any other key, including your `read:plugins` key, may pass only its own organization's ID as `organization_id`, and a different organization returns a 404. A separate rule covers keys that have no organization of their own: those must always pass `organization_id`.